**`API_TIMEOUT_MS` behind a Claude apps gateway**

`API_TIMEOUT_MS` is the Claude Code timeout you can lower to retry an unanswered request sooner. When developers reach models through a Claude apps gateway, which sends their requests to an upstream, the value has a floor: it must stay above the time the gateway takes to send the first bytes of a streaming response. Any request that waits longer than the value times out. Each retry that waits as long times out too, so the turn can end with `Request timed out`.